A data engineer at an architecture firm loads activity records into a warehouse table that requires an organization on every row. The nightly import fails on a sign-out record that has none.

The record is valid. In the Compliance API Activity Feed, certain activities belong to a member's account and to no single organization, so `organization_id` comes back as `null`. Examples include `user_logged_out`, `account_deleted`, and `trusted_device_enrolled`. The column should accept nulls, as should the one for `organization_uuid`, which has the same scoping.

She should also plan for limited coverage. The feed records these account-level activities only when the member's email address is on a domain that the parent organization has verified. A contractor whose address is on an unverified domain generates no new entries of this kind.